While reviewing a pull request at a map-printing company, an engineer asks why the list of destinations for Claude's Google login has only one entry. Surely, she writes, the server that hands out Google tokens belongs there too.

It doesn't need to be there. The pull request adds a `gcp_service_account_key` credential to a Claude Tag Bundle through the Claude Tag API, a beta limited to Claude Enterprise organizations. With this type, Claude Tag obtains the access token from Google and attaches it to Claude's request. The `allowed_hosts` field names the hosts of the Google APIs that Claude calls, and Google's token host can be left out.

Claude only fetches map tiles from Cloud Storage here, so the Python argument is complete as written:

```python
allowed_hosts=["storage.googleapis.com"]
```

If Claude later calls another Google API, that API's host joins the list.